**Q: How do elementary kids show what they learned at the end of one of these social studies lessons? I'm new to teaching and can't picture a kindergartner writing an essay.**

They don't write one. The closing task is called an exit ticket, and Anthropic's `k12-lesson-plan-creation` skill sizes it by grade band. For K–2 social studies it takes one of two forms: a drawing plus 1–2 sentences that the child dictates or writes, or a class discussion in which the teacher records the responses. For grades 3–5 the expectation rises to one paragraph that follows the claim-evidence-reasoning structure.